**Reserved MCP server names in Claude Code**

Reserved MCP server names are names that Claude Code keeps for itself, such as those of its built-in servers. If one of your MCP servers uses a reserved name, Claude Code doesn't load it and names it in a message:

```text
"workspace" is a reserved MCP server name and was not loaded
```

Rename the server in the place where you define it. For instance, `workspace` can become `my-workspace`.